Up to two weeks per audit, roughly 1,550 internal safety audits a year, and staff doing the work whose main jobs lay outside auditing: this workload was draining time and resources at a rate that was becoming unsustainable. It was the situation before automation with Claude at the energy company AES, as Anthropic's case study on the company describes it.